An interactive-fiction studio lets players type anything to Claude-driven characters, so some sessions could trip safety checks. The producer asks the developer a direct question: which humans will look at a flagged session?

It depends on the option that the studio uses on Claude Platform. Flagged cases found by automated safety monitoring are called Safety Cases. Under Enterprise Frontier Safeguards (EFS), the beta Zero Data Retention offering for eligible organizations, Anthropic Human Review is always off, and the studio's own team reviews them. Under Anthropic managed, the default, the reviewer is either a small, specialized team at Anthropic or the studio's team, and Enterprise Data Controls covers that choice.

If the studio picks EFS, it has to assign people to the reviews. If it wants Anthropic's reviewers, it stays on Anthropic managed, where Anthropic stores encrypted copies of prompts and responses.